CrowdStrike Charlotte AI automates triage of security detections. Its Claude Marketplace listing says the product is trained on decisions of elite analysts and that it triages detections, filters false positives and surfaces only what matters. The same listing, under the heading "Automate triage with battleground intelligence," claims that "Charlotte AI gets smarter with every threat stopped."